**State handles on unauthenticated MCP servers**

A state handle on a Model Context Protocol (MCP) server without authentication is necessarily a bearer token, since possession is the only thing the server can check. SEP-2567 (created 2026-03-11) says such a handle should be generated from a cryptographically secure random source with at least 128 bits of entropy, for example UUIDv4 or 22+ characters of URL-safe base64. It should never be derived from predictable inputs and should have a bounded lifetime. Anyone who obtains it has access for that lifetime.